Claude Tag takes data questions as ordinary Slack messages that mention `@Claude`. The user pastes the message into the channel where the metrics get discussed. Claude then either queries the data warehouse (the database holding the analytics tables, which must be connected to the channel) or reads the channel's history. It posts progress in that thread as it works, and the final result appears in the same thread.